# Memo to a new teammate: what async tools touch in our agent stack

Welcome aboard. Our sessions run on Claude Managed Agents with async tools, a beta that uses the header `managed-agents-2026-04-01`. Here is how that choice interacts with the rest of the platform.

**Nearly everything is compatible.** Sessions with async tools support permission policies, session budgets, subagents, advisors, workflow runs, defined outcomes, MCP servers, web fetch, scheduled deployments and OpenTelemetry spans. Two more are supported with a catch. A self-hosted sandbox needs its worker updated first, and with session webhooks a call might get no webhook.

**"Supported" doesn't mean every thread is async.** You can use an advisor model and outcome evaluations in these sessions, yet async tools don't apply to the advisor's thread or to the evaluation's thread. A thread that consults an advisor shows `running` during the consultation, and a message can wait for the advice.

**Subagents report on their own schedule.** A subagent's final reply to the primary thread is held until that subagent's turn ends, although it can send a message sooner. A subagent can also read a script's output and then wait without replying. The server can remind it once, and the reminder adds a model request.

**Async tools are a precondition for MCP Tasks.** An MCP Task is an MCP call that may run beyond the usual MCP tool time limit. Having async tools in the session is our half of the requirement. The MCP server's half is support for the MCP Tasks extension and for protocol version `2026-07-28`. Which calls turn into tasks is determined by the MCP server.